**Checking who lost an admin role on a parent organization**

A user losing an admin role on a parent organization shows up in the Claude Compliance API activity feed. The entry tells who it was through `user_id`, what role that person held when it was taken away through `role`, and whose admin roster changed through `parent_organization_id`. Such entries in the `GET /v1/compliance/activities` response have the type `parent_organization_member_removed`.